**Finding which Slack channels are set up for Claude Tag**

An administrator who wants to see the channels of a single Slack workspace that are already set up for Claude Tag can get them from Anthropic's beta API, with the most recent `created_at` first. Channels never set up do not appear there, since the complete channel list belongs to Slack. A 404 is the answer for a workspace that the organization owns only through a Slack Enterprise Grid and that has not yet been set up. The endpoint for this is List Slack Channels, `GET /v1/organizations/claude_tag/slack_channels`.